**From display name to model ID in a List Models entry**

Each model returned by the beta Claude API's `GET /v1/models` call (List Models) has a readable name and a separate unique identifier. The reference example illustrates this with an `active` model from the `opus` line, shortened here to five of its fields:

```json
{
  "id": "claude-opus-5-5",
  "display_name": "Claude Opus 5.5",
  "lifecycle": "active",
  "line": "opus",
  "type": "model"
}
```

The `type` value is always `model` for these objects. The name a person reads is "Claude Opus 5.5", and the identifier for that model is `claude-opus-5-5`.